**Run a tool or show the reply? Deciding after a Claude response**

An application that offers tools to Claude faces a choice each time a Messages API response arrives: execute something, or display text to the person who asked. The single-tool calendar example on `claude-opus-5-6` hits both cases. Its first response pauses because Claude needs the calendar result. Its second response, produced once that result is delivered, holds an ordinary sentence confirming the meeting. One field tells the two apart, and that field is `stop_reason`. It reads `"tool_use"` while a tool result is still owed and `"end_turn"` when the content is meant for the user.